To save time, a developer at a library consortium would like to point Claude Enterprise at every internal service at once, including a catalog test server with no sign-in. An MCP tunnel on Docker Compose calls for a tighter setup in two places.

First, choose routes carefully. A route, the proxy entry that maps a name to an internal URL, should lead only to an MCP server that requires OAuth, or to that server's authorization server when sign-in needs it. The unauthenticated test server stays out.

Second, narrow `upstream.allowed_ips` in `config/mcp-proxy.yaml`. This protects against server-side request forgery, so set it to the narrowest ranges that cover the routed servers. The reference config shows `10.0.0.0/8`; if the consortium's servers all sit in one small subnet, it lists only that:

```yaml
upstream:
  allowed_ips:
    - 10.0.12.0/24
```